**Q: Half my inquiries are so vague that I can't tell what the person needs. With the speed-to-lead skill, should the reply collect all the missing details at once?**

A: It shouldn't. The speed-to-lead skill in Anthropic's Small Business plugin puts such inquiries in its Unclear bucket and tells Claude to ask only one question: the one that settles which bucket the lead belongs in. The skill's reason is that a four-question form loses the lead, the opposite of what the reply is for. Its example:

```
Hi Sam,

Happy to help with this — one thing I need first: is this for a commercial
building or a house? Changes who I'd send and what it runs.

Thanks, Ray
```